# Reference: Remote Control error wording across Claude Code versions

Remote Control lets a browser or the Claude mobile app drive a Claude Code session on your machine. Several of its errors changed between releases, so one situation can read differently on two computers.

| Situation | Older behavior | Newer behavior |
|---|---|---|
| An environment variable turns off feature-flag evaluation | Before 2.1.154: "Remote Control is not yet enabled for your account" | "Remote Control requires feature-flag evaluation", naming the variable found |
| HIPAA configuration applied, Remote Control off | Before v2.1.267: "Remote Control isn't available for your organization due to its compliance policy" | "Remote Control is disabled by your organization's policy" |
| Organization policy not loaded on this machine, such as after an offline start | Before v2.1.281: "Remote Control is disabled by your organization's policy" | "Couldn't verify your organization's policy for remote control" |

One change affects behavior as well as wording. From v2.1.154 through v2.1.282, having `DISABLE_TELEMETRY` or `DO_NOT_TRACK` set is enough to get "Remote Control requires feature-flag evaluation". On those versions, update Claude Code to a release that supports Remote Control alongside these variables.

The table helps in reading old messages correctly. Someone on a release before 2.1.154 who sees "not yet enabled for your account" may simply have a flag-disabling variable set. A "compliance policy" message on a release before v2.1.267 corresponds to the HIPAA case. A "disabled by your organization's policy" message on a release before v2.1.281 may only mean that Claude Code started without a connection and never loaded the policy.